**Does our identity provider need its own route on the Claude Enterprise MCP tunnel, or just the MCP server?**

That depends on where the OAuth authorization server sits. It needs a route for OAuth sign-in through the tunnel in two cases: it is inside your network, or its source-IP allowlist blocks Anthropic. A route is the configuration line that maps a name to an internal host and port.

The wider rule limits what a route may point to. Route only to MCP servers that require OAuth and, if sign-in needs it, to their authorization server. An MCP server with no OAuth requirement shouldn't get a route, and neither should other internal services.